While testing a client-meeting brief on a public company, a developer notices that the band at the top has the name, headquarters and headcount but blanks where the revenue outlook and earnings per share should be.

The Sales / Business Development tear sheet in the partner-built S&P Global plugin (GitHub repository anthropics/financial-services) draws its Company Header from more than one query. Forward guidance and EPS (earnings per share) data come from Query 2, the earnings query, whose results are saved separately from the company profile:

```
/tmp/tear-sheet/company-profile.txt   Query 1
/tmp/tear-sheet/earnings.txt          Query 2
```

The skill's reference file therefore tells Claude to source from `earnings.txt` when populating the header, not just `company-profile.txt`. The developer's first check is whether `earnings.txt` holds the guidance, for example "6–8% organic growth", and whether the header was filled from it. Revenue guidance appears only if earnings data provides it.